A backend engineer named Tobias has inherited a large service and keeps asking the same questions: where is this function defined, who calls it, and what does its documentation say? He works in Alacritty and would like his coding assistant to have the lookups an editor offers.

Claude Code, Anthropic's agentic coding tool that lives in the terminal, gained this in version 2.0.74. That release added an LSP tool, where LSP stands for Language Server Protocol. The tool provides code intelligence features such as go-to-definition, find references and hover documentation, which match Tobias's three questions.

Version 2.0.74 also covered his terminal. It extended the `/terminal-setup` command to Kitty, Alacritty, Zed and Warp, so inside Claude Code he can run:

```
/terminal-setup
```